Component View and Client View are the two view types that the Zoom plugin for Claude (partner-built, in anthropics/knowledge-work-plugins) distinguishes in the Zoom Meeting SDK for Web. Component View is the npm option and uses:

```js
ZoomMtgEmbedded.createClient()
```

Client View is the CDN option and uses:

```js
ZoomMtg.*
```

The plugin's Component View UI customization reference puts confirming the view type first when a UI customization question comes up, since the customization options available are different for each view.